Permission policies in Claude Managed Agents control which tool calls can run across the agent toolset, MCP toolsets and custom tools. They are in beta on every model. In the Managed Agents API they are always on. The required beta header is `managed-agents-2026-04-01`. Beta headers give access to experimental features before those features become part of the standard API.